An unrecognized or unneeded device can be signed out of a Claude account from a distance, although its Claude Code login remains in place. The user opens Settings > Account, locates that device among the Active sessions, and opens the three-dot menu (⋮) beside it. The command to choose there is "Log out," and a modal then asks for confirmation before the session is terminated.